**I thought gradual ramps were only for big version jumps. We push heavy volume through Claude Opus 5.5 on the Claude API, so can we cut over overnight?**

Ramp it. The size of the version jump isn't what decides this; traffic volume is. Heavy traffic on the Claude API should move to Claude Opus 5.6 gradually, and the migration checklist lists that for all starting models, Claude Opus 5.5 included. It's true that Claude Opus 5.6 has the same prices as Claude Opus 5.5 and that your thinking and tool choice settings carry over, but neither fact removes the step. Test in a development environment first, then shift production load over in stages.